**Ending the copy-and-paste loop**

Tomasz, a materials engineer, asks an AI assistant for analysis scripts, pastes them into a terminal, and pastes the errors back. His largest simulation outputs sit on his department's cluster, which makes the loop even slower.

Claude Science, which he can turn on in Claude, removes the manual step, because Claude both writes and runs the code. It works with Python code, R code, and shell commands. By default the code runs in Anthropic's cloud. It can instead run on his own compute, meaning his computer or a server, lab machine, or cluster that he connects. For quick checks Tomasz can stay with the cloud default, and for the simulation outputs he can connect the cluster. Using R in the cloud requires turning on **Use the internet while making files** (in some accounts, **Allow network egress**).